LexisNexis Legal & Professional was described in Anthropic's August 23, 2023 announcement of Claude 2 on Amazon Bedrock as a leading global provider of information and analytics. According to that description, it serves customers in more than 150 countries across law firm, corporate, government and academic markets, and it is committed to responsibly developing AI solutions with human oversight. Anthropic said that Claude 2, accessed via Amazon Bedrock, would help power LexisNexis' legal AI capabilities.